**Q: Claude Tag setup is showing me a message instead of the next step. Where's the fix?**

Look under **Setup errors** on the Claude Tag troubleshooting page. It lists every message that setup can show in place of the next step and pairs each one with its fix, so find the wording on your screen and follow the matching entry.

Claude Tag is Claude working in your team's Slack channels, and setup runs at `claude.ai/admin-settings/claude-tag`. It requires the Owner role in a Claude organization on a Team or Enterprise plan. If you leave after pairing a Slack workspace, click **Resume setup** to continue from the next step. Choices on the launch step aren't saved until you click **Launch Claude Tag**.